Turning thinking off or forcing a tool call are request patterns to remove from Claude Sonnet 5 code before it targets Claude Opus 5.6, because the Opus model supports neither. Code that never sets an effort level is affected as well: it receives the default, which is lower on Claude Opus 5.6 than on Claude Sonnet 5.